# How to set up the floor view in the Claude for Manufacturing morning report

The daily-production-report skill, part of the Claude for Manufacturing plugin (a reference implementation in the anthropics/claude-plugins-official repository, not actively maintained), can draw each machine's figures on a schematic of the plant floor. This is Step 9a of the skill, and its detailed rules live in `reference/floor-schematic.md`, which Claude reads first.

**1. Start the setup turn.** Attach a floor plan, or ask for a floor view when no layout is on file. The setup has to happen with a person present: an unattended run never sets up, edits or re-maps a layout, and never draws a guess. With nothing on file, the report carries a single line saying so and explaining how to set one up.

**2. Review the proposed matches.** Claude states the count first. It then proposes each match with both spellings shown verbatim, and lists what did not match on either side.

**3. Approve area by area.** Claude asks for a yes per area. The first turn only shows the mapping. The second turn saves it, and only with a name or role that you typed yourself.

**4. Read the drawing.** Once the `### Floor layout - <site>` section exists in the plant profile, the skill draws from the report's figures block, the list of computed numbers behind the page, and computes nothing new. An unconfirmed mapping appears as a neutral outline with no figure. A machine with no data is grey, never 0%. A machine with data but no computable OEE (overall equipment effectiveness) is grey and labelled *OEE N/A* with its reason.

**5. Confirm your colours.** Colours follow the profile's `OEE thresholds` line. Until the plant confirms one, the defaults apply and the legend says so.